**Q: We're on Claude Fable 5.1 with default settings. I'd love to move to 5.2 and turn effort way down to save money, but surely that tanks quality?**

It didn't in Anthropic's coding test. On 463 problems of its SWE-bench Pro subset, the ones whose reference solutions also pass without network access, Claude Fable 5.2 at `low` effort solved 94.6% of tasks for $0.39 USD per solved task. Claude Fable 5.1 at its default `high` effort solved 92.4% of the same problems for $1.17 USD.

So the newer model at `low` solved more tasks for about a third of the cost. The subset's scores aren't comparable to the public leaderboard, so confirm on your own workload, and check Fable 5.2's data retention requirements before trying it.